**I'm writing a parser for the Update a Memory response. What comes back on success?**

A 200 response from the Claude API's beta Update a Memory endpoint is a memory object with ten fields. With placeholder values, it looks like this:

```json
{
  "id": "id",
  "content_sha256": "content_sha256",
  "content_size_bytes": 0,
  "created_at": "2019-12-27T18:11:19.117Z",
  "memory_store_id": "memory_store_id",
  "memory_version_id": "memory_version_id",
  "path": "path",
  "type": "memory",
  "updated_at": "2019-12-27T18:11:19.117Z",
  "content": "content"
}
```

The `type` field holds `"memory"`. Let your parser accept `null` for `content`, because that is its value under `view=basic`, the default for updates. `content_size_bytes` and `content_sha256` are always set.